# Questions and answers: hook types in the Python Agent SDK

**Which events can a Python hook handle?**
The `HookEvent` type in `claude-agent-sdk` names ten: `PreToolUse`, `PostToolUse`, `PostToolUseFailure`, `PermissionRequest`, `UserPromptSubmit`, `PreCompact`, `Notification`, `Stop`, `SubagentStart` and `SubagentStop`. The TypeScript Agent SDK offers further events that are absent from this list.

**What does a callback receive and return?**
A `HookCallback` takes three arguments: `input` (a `HookInput`), `tool_use_id` (`str | None`, supplied for tool-related hooks) and `context` (a `HookContext`). Its return type is `Awaitable[HookJSONOutput]`.

**How does the callback know which kind of input it has?**
It reads `hook_event_name`. `HookInput` is a union of one input type per event, including `PreToolUseHookInput`, `PostToolUseHookInput`, `UserPromptSubmitHookInput` and `PermissionRequestHookInput`, and that field discriminates among them.

**What is in `context`?**
Very little so far. `HookContext` is a `TypedDict` with one entry, and that entry is labelled as being for abort signal support in the future:

```python
class HookContext(TypedDict):
    signal: Any | None  # Future: abort signal support
```

**How long may a hook run?**
Callbacks are configured through `HookMatcher`, the dataclass that matches hooks to events or tools. Its `timeout` field is a number of seconds. Without it, `UserPromptSubmit` defaults to 30 seconds and most events default to 600 seconds.

**Can a broken callback stop the action?**
Yes. Set `on_failure="block"` on the `HookMatcher`, and the action is blocked when a callback fails. The other accepted value is `"continue"`, and the field is `None` when not set.